A session event stream on a self-hosted Claude Managed Agents server can be closed by the server after 10 minutes without events. This can occur while the agent is still working, so a closed stream doesn't show that the turn finished. A basic Python SDK loop like this one makes no attempt to reconnect:

```python
with client.beta.sessions.events.stream(session_id) as stream:
    for event in stream:
        print(event.type)
```

Here `client` is an `Anthropic()` instance and `session_id` is the session's ID.